**Q: Smoke tests against a customer's new EFS workspace: is the profile ID needed, or is that a production-only thing?**

Include it in tests too. When a customer holds their own bucket under Enterprise Frontier Safeguards (EFS) on Claude Platform, the test requests that you send before launch go through that customer's linked workspace and carry the customer's user profile ID. That ID identifies the profile that Anthropic approved after you onboarded the customer. The rule doesn't change once real traffic begins: each request made for that customer goes through the linked workspace with the user profile ID attached. After your tests, the customer checks their bucket for the new objects.